# Troubleshooting: an MCP App misbehaves and you want to report it

**Symptom.** You built an interactive UI with MCP Apps, an extension of the Model Context Protocol (MCP), and it doesn't render or its tool calls don't work as expected.

**Check that a host is involved.** After `npm run build && npm run serve` on macOS or Linux, the default configuration makes your server available at `http://localhost:3001/mcp`. Seeing the app render also requires an MCP host that supports MCP Apps.

**Try the test host.** The GitHub repository `modelcontextprotocol/ext-apps` (https://github.com/modelcontextprotocol/ext-apps) is the home of the MCP Apps source code, examples and issue tracker. Among the examples is basic-host, a test host for development. On macOS or Linux:

```bash
git clone https://github.com/modelcontextprotocol/ext-apps.git
cd ext-apps/examples/basic-host
npm install
SERVERS='["http://localhost:3001/mcp"]' npm start
```

Open `http://localhost:8080`, select your tool and call it. The host fetches the UI resource and renders it in a sandboxed iframe, where you can interact with the app and verify that tool calls work.

**Report what remains.** MCP Apps is under active development, and the route for reporting a problem is a GitHub issue. Open one at https://github.com/modelcontextprotocol/ext-apps/issues, the tracker of the repository you just cloned. The same tracker accepts ideas for improving MCP Apps, so if your investigation ends with a suggestion instead of a defect, it still goes there as an issue.